**Legal and regulatory matters in the MCP finance community**

Interpreting laws, taking positions on regulatory policy, handling procurement, discussing commercial terms, and engaging with regulators or industry bodies on their behalf all fall under legal, regulatory and commercial advice or coordination. Although its participants come from regulated financial institutions, the Model Context Protocol (MCP) group that excludes this whole category from its scope is the Financial Services Interest Group (FSIG).